A maintenance supervisor wants to be sure that the morning paperwork looks for machines needing isolation before it gets to output figures. The `daily-production-report` skill in the Claude for Manufacturing plugin does a lockout check on every run, ahead of step 1, to find the machines to lock out. It uses a script from the `morning-plant-pulse` skill:

```
python3 -I <this skill's folder>/../morning-plant-pulse/scripts/pulse_compute.py \
  --exports <export folder> --safety-only [--profile <profile_path>] [--diagnoses <folder of diagnosis records>]
```

The command is skipped only when the pulse already ran the script, which happens in Chain 3, the plugin's overnight run. `--profile` is left out when the report is for a site other than the plant profile's default. Outside Chain 3 the script is never run with `--out`, because the report's figures come from the skill's own later steps.